`tool.output` is an OpenTelemetry span event in Claude Code, Anthropic's agentic coding tool. Version 2.1.283 added three kinds of output to it: the outputs of MCP tools, of WebFetch and of WebSearch. The addition is conditional, applying when this environment variable is set:

```
OTEL_LOG_TOOL_CONTENT=1
```